**Q: Our services are written in several languages, and I assumed the SDK client for Claude Models on Google Cloud (Anthropic managed) has the same name everywhere. Is it always `AnthropicGoogleCloud`?**

That name holds only for Python and TypeScript. The client for Claude Models on Google Cloud (Anthropic managed), currently in beta, is named differently in the other SDKs:

| Language | Client |
| --- | --- |
| Python | `AnthropicGoogleCloud` |
| TypeScript | `AnthropicGoogleCloud` |
| C# | `AnthropicGoogleCloudClient` |
| Go | `googlecloud.NewClient()` |
| Java | `GoogleCloudBackend` |
| PHP | `Anthropic\GoogleCloud\Client` |
| Ruby | `Anthropic::GoogleCloudClient` |
| Rust | `google_cloud::Client` |

Java is the easiest to misremember, since its name ends in `Backend`. C# adds a `Client` suffix to the Python name, and in Go you call the function `googlecloud.NewClient()`.